**What does a full GitHub mount entry look like for a Claude Managed Agents session, field by field?**

It is an object in the session's `resources` array. This one, sent over raw HTTP to `POST /v1/sessions` under the `managed-agents-2026-04-01` beta header, uses five fields:

```json
"resources": [
  {
    "type": "github_repository",
    "url": "https://github.com/owner/repo",
    "mount_path": "/workspace/repo",
    "authorization_token": "ghp_...",
    "checkout": { "type": "branch", "name": "feature-branch" }
  }
]
```

`type` marks the resource as a GitHub repository, and `url` says which one. `mount_path` is where the repo gets mounted, here `/workspace/repo`. `authorization_token` carries your GitHub token, shown as the placeholder `ghp_...`. `checkout` is an object and not a plain string: its `type` is `branch` and its `name` is the branch you want, `feature-branch` in this case.